**The deposition-prep skill: purpose and structure**

The litigation-legal plugin in Anthropic's GitHub repository anthropics/claude-for-legal includes a skill called deposition-prep, invoked as `/deposition-prep [witness name]`. Its job is to build a deposition outline for one witness. To do that it pulls the witness's documents from the eDiscovery platform, arranges topics around the case theory, and surfaces impeachment material, meaning material for confronting the witness, such as prior statements in the record. Requests phrased as "depo prep for [witness]", "build a depo outline" or "prepare for [name]'s deposition" are the ones it is written to handle.

Its instructions to Claude begin with context. Claude is to read the case theory and key facts from this file:

```
~/.claude/plugins/config/claude-for-legal/litigation-legal/CLAUDE.md
```

Next it collects documents that the witness authored or that mention the witness, and then it assembles an outline with four kinds of content: background, key documents, topics tied to the theory, and impeachment material.

The skill calls a deposition outline a map, drawn from the documents and the case theory, and gives it four stages: background, lock in the good facts, confront with the bad ones, and box in on the theory.

On emphasis, the skill advises leading with the strongest confrontation. It offers two reasons: a witness is freshest at the start, and a judge or jury is most likely to see the opening pages of the transcript. With an adverse witness, the tightest questions belong in the tightest sequences. A rebuttal closing prepared after the deposition demands stricter calibration again, since the tribunal remembers the first two minutes and the last two.